**Typed requests and typed replies in the Anthropic Rust SDK**

Every request and response in the Anthropic Rust SDK has a type, and all calls to the Claude API are async. The SDK is in beta, which means that minor releases ahead of 1.0 can break existing code. Typing shapes both directions of a call.

On the way out, `MessageCreateParams::builder()` offers one method per request parameter. The compiler enforces completeness: a request that lacks a required parameter does not compile, so the omission is found before the program runs. Richer settings are values of their own types. Below, `.system()` supplies the system prompt, `ThinkingConfigAdaptive::new()` requests adaptive thinking, and the effort level is an `EffortLevel` placed inside an `OutputConfig`:

```rust
let question = MessageParam::user("Hello, Claude");
let params = MessageCreateParams::builder()
    .model(Model::ClaudeOpus5_6)
    .max_tokens(1024)
    .messages([question])
    .system("Be brief.")
    .thinking(ThinkingConfigAdaptive::new())
    .output_config(OutputConfig::new().effort(EffortLevel::High))
    .build();
let message = client.messages().create(params).await?;
```

On the way back, a reply holds a list of content blocks in `message.content`, and each block is a variant of `ContentBlock`. When text is all that matters, `message.text()` returns it. Anything else is read by matching on the variants:

```rust
for block in &message.content {
    match block {
        ContentBlock::Thinking(block) => println!("Thinking: {}", block.thinking),
        ContentBlock::Text(block) => println!("{}", block.text),
        _ => {}
    }
}
```

A thinking block exposes its content in the `thinking` field, and a text block exposes its content in `text`. The closing `_ => {}` arm skips the block kinds that the program has no use for.